Building an array of every stored filename means visiting Claude Files API uploads one at a time. The TypeScript SDK supports this with an async iterable that yields one file object per iteration, each exposing `f.id`, `f.filename` and `f.size_bytes`. That iterable comes from `client.files.list()`, which can be called with no arguments and is read with `for await`. It works on SDK 0.119.0 or later without a beta header, and not on Amazon Bedrock or Google Vertex AI.

```typescript
import Anthropic from "@anthropic-ai/sdk";

const client = new Anthropic();
const names: string[] = [];
for await (const f of client.files.list()) {
  names.push(f.filename);
}
```